**One request, several kinds of output**

Darnell builds software for a sales team that wants a workbook of quarterly figures and a slide deck from the same data. His workaround is two separate pipelines with glue code between them.

Claude Skills (packages of instructions, code and resources) are composable: multiple Skills can work together in a single request to handle a complex workflow. With the beta API in the anthropic Python SDK, as shown in the October 14, 2025 Claude Cookbook, he lists both Anthropic-managed Skills in `container`:

```python
response = client.beta.messages.create(
    model="claude-sonnet-4-6",
    max_tokens=4096,
    container={"skills": [
        {"type": "anthropic", "skill_id": "xlsx", "version": "latest"},
        {"type": "anthropic", "skill_id": "pptx", "version": "latest"},
    ]},
    tools=[{"type": "code_execution_20250825", "name": "code_execution"}],
    messages=[{"role": "user", "content": "Create a Q3 workbook and a summary deck."}],
    betas=["code-execution-2025-08-25", "files-api-2025-04-14", "skills-2025-10-02"],
)
```

The code execution tool is mandatory when using Skills, and `container` exists only in the beta API.